Skills and Projects in Claude serve different needs. Skills are for repeatable procedures that Claude should apply automatically, such as brand guidelines, an analysis framework or a report format. Projects are for work that needs accumulated context, such as a product launch, a research project or an ongoing campaign. The two aren't exclusive: a skill also works in chats inside a Project, so both can be used together when work benefits from persistent context as well as standardized procedures.